**Nobody at my company types "Reset Active Directory password." They say they can't get into email. Is there an example of Claude bridging that gap with a knowledge base in the prompt?**

Anthropic's IT support example illustrates it. The prompt holds two entries, "Reset Active Directory password" and "Connect to VPN", and asks Claude to write and answer its own test questions. Neither question in the sample reply quotes a title. "I can't log into my email. I think I forgot my password" is answered from the password reset entry, and "I'm working from home today. How do I access internal resources?" is answered from the VPN entry.

Both answers preserve the order of the entry's steps. The password answer, for instance, runs from visiting password.ourcompany.com to entering the username, clicking "Forgot Password" and following the emailed instructions.